A report of resolved requests for more usage in a Claude Enterprise organization covers current members only, because the Spend Limits API excludes requests from people who are no longer in the organization. To build the report, filter by `status[]` with `approved` and `denied`; the third value, `pending`, marks requests still waiting. Add `actor_ids[]` to restrict it to certain requesters. The newest entries come first. All of this is done through `GET /v1/organizations/spend_limit_increase_requests`, authenticated by an Enterprise Admin API key that has the `read:spend_limits` scope.